Who owns this system, where does it run, what does it depend on, and what depends on it? Questions like these, along with what a system is and the real names of things, concern how an organisation's own systems are built and run. In the incident.io plugin for Claude, the skill that answers them is called `architecture`.